**If I set an organization default model in Claude Enterprise, are members locked to it? I have a few power users who will complain.**

No, an organization default doesn't lock anyone in. It is the model that new conversations start on, and members can still switch models in their own conversations. A member's choice also carries over: after they pick a different model, their next conversation uses that pick. This lasts until you change the organization default, which resets those selections. It is worth telling your power users before you change the default, since the model they picked will be reset and they will need to choose it again.